Aisha, a contractor building a mobile app, has both a personal claude.ai account and a key from her client's AI proxy. She wants to be sure that Claude Code uses the client's key for this project.

The client's proxy is an LLM gateway, which an organization runs between Claude Code and the model provider. Running `/status` in a Claude Code session opens the **Status** tab, where two kinds of lines settle her question.

An `Auth token` or `API key` line naming `ANTHROPIC_AUTH_TOKEN`, `ANTHROPIC_API_KEY`, or an `apiKeyHelper` confirms that a gateway credential is active.

The `Login method` line is the warning sign. If it names a claude.ai account and no other line shows her gateway credential, Aisha has to set the credential herself, for example by exporting `ANTHROPIC_AUTH_TOKEN` if the client called it a bearer token.